Linting an older SAPUI5 app leaves a junior developer named Wen with two piles of findings: code that relies on global namespaces, and controls marked as deprecated. Wen wants to clear each pile with a dedicated tool. UI5 Modernization, a claude.com marketplace plugin for modernizing SAPUI5 and OpenUI5 applications, has fix skills for both. They belong to its set of 19 skills that target specific UI5 linter rule categories.

Two skills handle global namespace elimination:

```
/fix-js-globals
/fix-xml-globals
```

One skill handles deprecated control replacement:

```
/fix-deprecated-controls
```

Each of them uses the UI5 linter for both detection and verification. Wen can invoke them individually, working in a UI5 project with `ui5.yaml` and a clean git working directory, as the plugin requires.